**Q: Whose identity does a token from a Claude API federation rule carry? I'd also like to point at the service account by its name, since the IDs are hard to read.**

Tokens minted through a federation rule act as the rule's `target`. When you create a rule, the target is currently always a service account, identified by its tagged ID:

```json
"target": {
  "type": "service_account",
  "service_account_id": "svac_01SDCCSbTxrXDpWc1phhtcfK"
}
```

Selecting by name isn't possible. The `service_account_name` field reports the service account's display name at read time, and it is ignored on writes. The service account must already exist in your organization, or the request fails with 400. When reading a returned rule, check `target.type` before the other fields.